**Signing a Zoom Video SDK token on the server**

To turn a Zoom Video SDK payload into a signed JWT, the Zoom plugin for Claude's example uses the HS256 algorithm and the secret stored in the environment variable `ZOOM_VIDEO_SDK_SECRET`. The signing call, `KJUR.jws.JWS.sign`, comes from the `jsrsasign` library and takes the algorithm, the stringified header, the stringified payload and the secret. The frontend receives the token under the key `signature`:

```typescript
return Response.json({ signature: token });
```

This logic runs on the backend, in the route file `api/zoom-token/route.ts`.